**Restoring customizations for a background session**

If a Claude Code background session was launched from the shell with `claude --bg --safe-mode`, your customizations are off for it. Bringing them back for the same conversation takes two shell commands: first `claude stop <id>`, then `claude --resume`. This step is optional, and the session can stay as it is. You can recognize such a session in agent view (`claude agents`, research preview) by pressing `Space` on its row: the peek panel shows `safe mode · customizations are off`.